**Q: Since updating Claude Code, I'm asked before Claude runs `/security-review`, and a skill's git commands halt in my bare-repo worktree. Are these related?**

Both came in Claude Code 2.1.323 (November 12, 2026). That release changed `/security-review` to ask before Claude runs it. It also changed the inline git commands in skills so that, in bare-repository worktrees and similar folders, they stop until you allow them. The changes were described as applying outside auto mode and bypass. In other permission modes, approve the `/security-review` prompt when it appears, and allow the skill's git commands so they can continue in that folder.